**Continuing after a stand-in progress update**

A stand-in progress update is a `thinking` block that can end a Claude API response that stopped early on `max_tokens`, `model_context_window_exceeded` or `stop_sequence`. It occurs on models that support the beta progress updates feature, such as `claude-opus-5-6`. To continue, send the assistant message back unchanged. Then add a `user` message with a `tool_result` for each `tool_use` block in that assistant message.